**Q: How do I enable usage reporting for Claude Desktop, and how soon does it kick in?**

For a Claude Desktop third-party (Desktop 3P) deployment, an Owner or Primary Owner turns it on in the Enterprise Admin Console:

1. Go to **Organization settings > Desktop 3P > Telemetry & updates**.
2. Turn on the **Report desktop usage to this organization** switch.

An app that is already running starts reporting at its next configuration check, which happens every 10 minutes by default. The switch controls usage analytics, the count of sessions and tokens in the Claude and Code tabs, which is off by default. HIPAA-ready organizations and organizations with customer-managed encryption keys can't turn it on.